**Glossary: three version IDs that are easy to confuse**

Automation on the Plugins API (Claude Enterprise only, Enterprise Admin API key) deals with three version IDs for one plugin, and they can all differ.

**`served_version_id`.** This field names the version that members are served. The plugin object's `reach` (how far a version extends on members' machines and beyond) and `content_scan` (its scan result) describe this version and no other.

**`latest_version_id`.** This field names the newest version. When it differs from `served_version_id`, a newer version exists that the plugin-level fields say nothing about, so list the versions with `GET /v1/organizations/plugins/{plugin_id}/versions`. If the unserved version meets one of your security flagging tests, fetch its files by placing its ID where `{served_version_id}` stands in `GET /v1/organizations/plugins/{plugin_id}/versions/{served_version_id}/content`. The field also exposes a *waiting version*, one that is stored and not yet served. Such a version moves `updated_at` once it becomes the served version, but storing it does not necessarily do so. Comparing `latest_version_id` with the previous run's value is how you notice it.

**The ID your release pipeline last set.** This one lives in your own records. Keep it each time you send `POST /v1/organizations/plugins/{plugin_id}` with a `served_version_id`, because a run with nothing to promote needs it. Copying it from the plugin's `served_version_id` is unsafe, as that field might point to a version saved in claude.ai.

**Pin.** A pin keeps members on one chosen version. Your own uploads are always held back by it, while a version saved by an administrator in claude.ai is not always held back. Sending the wanted ID on every run, even when it is already served, sets the pin through the API again and cancels any wait.